**After clicking accept on the BAA, what proof do I end up with?**

With Claude Models on Google Cloud (Anthropic managed), you accept Anthropic's Business Associate Agreement (BAA) in the Claude Console as part of enabling HIPAA readiness, which is permanent. Anthropic then emails a record of your acceptance to the address that was entered during account setup.

There is one exception to plan for. If any workspace in the organization has a customer-managed encryption key, Anthropic might not send that email. In that case, download the BAA from the **HIPAA compliance** card in the Claude Console after you accept, rather than waiting on your inbox.